Two plugins need automated releases at an accounting firm: a brand-new expense classifier and a year-old reconciliation helper. The engineer writing the runbook isn't sure whether both begin at the same place.

They don't. With the Plugins API for Claude Enterprise, the one-time release-pipeline setup for a new plugin has four steps:

1. Find the marketplace to upload into.
2. Create the plugin from the first build with `POST /v1/organizations/plugins`.
3. Check that version's content scan.
4. Pin the plugin by setting `served_version_id`, so later uploads are stored without being served.

The classifier starts at step 1. The helper already exists in a `manual` marketplace, so whether or not it is pinned, the engineer picks the version to serve, keeps its ID, and starts at step 3.

The runbook should flag step 4. A plugin cannot be unpinned, so every later build meant for members must be promoted.